**Where the English language arts lesson guidance for Claude for Teachers is kept**

When a teacher wants a standards-aligned lesson plan in English language arts (ELA), Claude needs pedagogy specific to that subject: what to clarify first, how to ground the lesson in standards, and how to structure it by grade band. Claude for Teachers supplies this through its lesson-building skill, `k12-lesson-plan-creation`, which pulls in a subject reference once the subject is ELA. That reference is `references/ela.md`, published in the anthropics/k12-teacher-skills repository on GitHub.